**If plugin A depends on plugin B, can I accidentally break A by disabling B in Claude Code?**

Claude Code 2.1.143 added dependency enforcement to guard against that. `claude plugin disable` refuses when another enabled plugin depends on the one you are trying to turn off, and it shows a copy-pasteable disable-chain hint. Enforcement also works in the other direction: `claude plugin enable` force-enables transitive dependencies, meaning the plugins your target needs and the ones those need in turn. In your example, disabling B is refused while A is enabled, and enabling A turns B on.